**We barely call the Claude Tag API, yet a channel setup request came back 429. How is that possible, and how long should we wait?**

The limit might be Slack's. A `429` from the Claude Tag API, which is in beta for Claude Enterprise organizations, has two possible causes. Your organization may be over one of the Claude Tag API rate limits, or Slack may have limited the channel lookup that a setup request performs. The second cause fits what you describe.

Handling is identical for both, and you don't have to guess the delay. Read the `retry-after` response header, wait that number of seconds, and then resend the request.